**Packages for the Claude Cookbook SubQuestionQueryEngine recipe**

`llama-index`, `llama-index-llms-anthropic` and `llama-index-embeddings-huggingface` are the three Python packages installed by the Claude Cookbook's SubQuestionQueryEngine recipe (March 1, 2024). That recipe uses LlamaIndex to split multi-document queries into sub-questions, with Claude Opus 5.5 as the LLM and a Hugging Face model for embeddings. Each package gets its own `%pip` line at the start of the notebook:

```python
%pip install llama-index
%pip install llama-index-llms-anthropic
%pip install llama-index-embeddings-huggingface
```